**Q: I've used Claude Code for a long time and always thought of it as keyboard-only. Is there a way to talk to it, and would I then approve permissions by voice?**

You can talk to Claude in Claude Code through a voice call. During a call, you speak, Claude answers out loud, and it passes your requests along to the Claude Code session. Permission prompts and plan approvals still show up on screen for you to answer, so keep the display in view.

Voice calls are in beta. They're available on Pro, Max, Ultra, and Team plans, on the web, in Claude Desktop, and on Claude Mobile for iOS and Android.